**The chat search and memory toggles in Claude's legacy memory**

Past chat search and memory can each be switched off and on again by the user in Claude's legacy memory experience, which a small number of Team and Enterprise organizations still use. Both controls are in Settings > Your Claude, or in Settings > Capabilities in the older Settings layout. Re-enabling has one limit: when an owner has disabled memory for the whole organization, individual users cannot turn memory back on themselves.